Marek edited the definition of his Claude Code data-cleaning helper so that it would compact sooner. He typed the number in a hurry and now can't tell whether Claude Code accepted it or skipped it.

The debug log answers that question. A subagent's `autoCompactWindow` frontmatter field, available in Claude Code v2.1.296 or later, takes a token count of `100000` or more, written as a plain integer such as `200000`. To check whether Claude Code ignored the value, Marek starts it in debug mode from his shell:

```bash
claude --debug
```

He then searches the debug log for this text:

```text
invalid autoCompactWindow
```

A match tells him that the value was ignored, and he rewrites it as a plain integer of at least `100000`. If his value already meets that rule and nothing changes, one cause to check is whether it sits below the auto-compact window the subagent would otherwise inherit.